**What happens to Chat and Chat + Claude Code seats at renewal**

A Claude Enterprise organization that currently divides its members between the legacy Chat and Chat + Claude Code seats keeps that split only until its next renewal, unless it is HIPAA-ready. HIPAA-ready organizations are provisioned with the two separate seat types and aren't eligible for a unified one. For the other organizations, signing the new contract replaces both legacy types with one seat that covers Chat, Cowork, Claude Code and more. That replacement is called the single Enterprise seat model.